**What is the Workspace Billing role in Claude Platform for, and how does somebody end up with it?**

Workspace Billing lets a member view a workspace's billing information. Nobody can hand it out as a manual assignment, which sets it apart from roles such as Workspace User or Workspace Developer.

The only route to it is inheritance. A member who holds the organization billing role automatically receives Workspace Billing access, and that access covers all of the organization's workspaces. If someone on your finance team should have Workspace Billing, the thing to change is their organization role, keeping in mind that the inherited access won't be limited to one workspace.